Syntax errors pile up when a developer at a subtitling studio pastes an example alert query for the studio's Claude organization straight into her log tool. She wonders which product the query was written for.

It was written for none. Each of Anthropic's sample detection rules for Security posture on Claude Platform is a plain description plus a query in no particular query language, so it needs translating for her security information and event management (SIEM) system.

Names in the queries come in three kinds. Fields such as `type`, `status` and `actor.user_id` are Compliance API Activity Feed field names. `stored_at` is the samples' name for the time she stored an activity. Any other name is her own list or alias, like `allowed_user_ids` in this fragment:

```sql
actor.type == "user_actor" AND actor.user_id IN allowed_user_ids
```

She keeps that list of `user_id` values in the SIEM herself.